A florist heading into a busy week asks how long her list of must-do emails should be, and whether anything gets dropped to keep it tidy. The inbox-manager skill in Anthropic's Small Business plugin answers this in its triage rules for "Needs you," the bucket of mail the owner personally has to act on. The target is five items where possible. Five is not a hard cap: if eight messages qualify, all eight are listed. Twenty is read differently. At that count, the rules say the threshold is wrong and the triage needs tightening, and that the owner does not need a longer list. On a heavy day she might see eight items, but twenty would point to a sorting problem.